A bird-identification app has a script that takes a model name and appends a release date to it, a habit its developer picked up to keep deployments reproducible. A second config field holds a shorter nickname for experiments. The developer now wants to add Claude Opus 5.6 and wonders what belongs in each field.

On the Claude API, both fields get the same string:

```text
claude-opus-5-6
```

This is a fixed model ID. It has no date suffix, so the script should not append one, and no separate alias exists, so the nickname field has nothing different to hold. The developer can collapse the two fields into one for this model. Setting the ID is only the first step of a migration, because Messages API requests that worked on the previous model can return a 400 error on Claude Opus 5.6.